**Q: I've transferred labels with scANVI. I recall the bio-research plugin's scArches guide using two cutoffs on confidence, 0.5 and 0.7, rather than one. Do I have that right?**

Yes. In the scvi-tools skill of Anthropic's bio-research plugin, the scArches reference counts cells with confidence below 0.5 as low confidence, and filters to high-confidence cells by keeping those with confidence of at least 0.7. Confidence is each cell's highest prediction probability, stored in `obs['prediction_confidence']`. The same evaluation step checks the distribution of predicted cell types and the mean confidence.

```python
print(adata_query.obs['predicted_cell_type'].value_counts())

print(f"Mean confidence: {adata_query.obs['prediction_confidence'].mean():.3f}")
print(f"Low confidence (<0.5): {(adata_query.obs['prediction_confidence'] < 0.5).sum()}")

high_conf = adata_query[adata_query.obs['prediction_confidence'] >= 0.7].copy()
```